A finance analyst preparing a budget proposal needs figures from a real company that put AI agents into daily operation. ABC Legal, a U.S.-based legal document delivery company with 1,100 employees, supplied some in an Anthropic customer story dated August 17, 2026. As of July 2026, CTO Brandon Fuller and his team had tracked three numbers: 50+ agents built with Claude Managed Agents in production, about 310 employees across every department using Claude for daily work, and a cost reduction of up to about 50%. The last figure carries conditions that the analyst should keep when quoting it. It is an upper bound, it applies to the cost of the human tasks that some agents cover rather than to the company's costs overall, and it was measured before heavy optimization.